**Review notes on a draft rollout plan for Claude Desktop for macOS**

An administrator on a Claude Team plan submitted a deployment plan for review. Three of its statements drew comments.

> "The app will stay on the version we deploy until we ship a newer one."

This is not the default. Claude Desktop for macOS updates automatically when new versions are released. The version stays under the team's control only if auto-updates are disabled via enterprise policies, the settings an organization applies to the app. The plan needs either that policy or a sentence accepting automatic updates.

> "Employees have standard accounts and will update the app themselves."

Check this against the install location. Claude Desktop installs to `/Applications`, the system folder. Updating a copy there takes administrator access, along with write permissions to `/Applications`, to `Claude.app` and to all the files it contains. Employees without administrator access do not meet that requirement. A copy in `~/Applications`, the user folder, is the one that can be updated without administrator privileges.

> "Configuration is out of scope, since there is nothing to set centrally."

Several things can be set. Enterprise configuration for Claude Desktop covers settings such as auto-updates, extensions and MCP servers (servers built on the Model Context Protocol open standard). The update decision from the first comment belongs there, so the plan should include a configuration step.

*Requested changes:* state the auto-update policy, state who performs updates given the install folder, and add a configuration section.